# Guidelines and enforced rules in Claude Code

Claude Code consists of a model, Claude, and a harness, the program around the model that applies configuration. The two treat instructions differently.

`CLAUDE.md` is a file of instructions that the model reads. It is meant for guidelines: Claude follows them almost every time, and it is allowed to decide that one doesn't apply. That suits a preference such as `Prefer named exports`, which has plenty of exceptions. It doesn't suit `Never read .env`, `Always run the formatter after editing` or `Don't touch the migrations folder`. A rule with zero exceptions belongs in a hook, a deny rule or a managed setting, all of which the harness applies itself.

Hooks run something of yours at fixed points in Claude's loop, for example before or after a tool call, when Claude tries to stop, or when a session starts. What runs can take four forms:

- a shell command, which is the usual case
- a POST to an HTTP endpoint
- a tool call on one of your MCP servers
- a `prompt` or `agent` hook, which lets a model decide

The fourth form differs from the others. Because a `prompt` or `agent` hook hands the question to another model, its outcome isn't deterministic. Enforcement calls for a `command`, `http` or `mcp_tool` hook.

Auto mode, the permission mode that lets commands run without your approving each one, is also a judgment. It is a classifier model that assesses actions. It does this well, but it can be wrong. You can tune what it treats as risky, and an organization can turn it off entirely. For those reasons, "never" rules go in deny rules or hooks instead of depending on auto mode.